A developer building a travel assistant sees it crash when a traveler asks about the weather in two cities. Her code reads the first tool request in Claude's reply, answers it, and ignores everything after it. She had assumed each reply could ask for only one thing.

The assumption is the bug. Parallel tool use is on by default in the Claude API, which means Claude may call multiple tools in a single response. Such a response has a `stop_reason` of `tool_use`, and one assistant turn can hold several `tool_use` blocks, each one a request to run a tool. Nothing has to be switched on for this to happen.

With the Python SDK, her handler should gather every request from the response:

```python
tool_uses = [block for block in response.content if block.type == "tool_use"]
```

She then answers each collected block with its own `tool_result`.